**Q: My deployment just finished provisioning in Microsoft Foundry. What's a quick Python smoke test, and which bits do I edit?**

Use the `AnthropicFoundry` client from the `anthropic` package, with your API key stored in `ANTHROPIC_FOUNDRY_API_KEY`:

```python
import os
from anthropic import AnthropicFoundry

client = AnthropicFoundry(
    api_key=os.environ.get("ANTHROPIC_FOUNDRY_API_KEY"),
    resource="example-resource",
)

message = client.messages.create(
    model="claude-opus-5-6",
    max_tokens=1024,
    messages=[{"role": "user", "content": "Hello!"}],
)
print(message.content)
```

There are two spots to edit. Swap `example-resource` for the name of your Foundry resource. If you gave the deployment a custom name, put that name in `model` in place of `claude-opus-5-6`, the ID for Claude Opus 5.6. Claude's reply is in `message.content`.